**Claude Desktop cards that ask the IT team about OpenSSH**

"Ask your IT team to install Microsoft OpenSSH 9.4 or newer, then quit and reopen Claude" means that Claude Desktop found no usable OpenSSH client and therefore used its built-in SSH client. "Quit and reopen Claude; if this comes back, ask your IT team to let Claude use the system OpenSSH client" means that the device couldn't start the OpenSSH client earlier in this run of the app. Both appear for hosts that need the device's OpenSSH client.